Rather than create separate context structures for AI, Asana chose to have agents work the way its human collaborators do: holding a defined role, receiving task assignments, reading and writing messages, and appearing in the same activity feeds. Extra safeguards would govern what the agents can access and share. This decision, made when the company began building AI agents, placed them within the model Asana already used to map tasks, projects, goals, and conversations, known as the Work Graph.